Starting a fresh TypeScript project for a community theatre's box office, a developer wants Claude to look up seats and wants the arguments checked before her function uses them. She asks which way of declaring the function is the preferred one.

For the beta tool runner in the Anthropic TypeScript SDK, which runs tools automatically when Claude calls them, the recommended helper is `betaZodTool()`. It produces type-safe definitions validated by Zod. She should confirm the installed Zod release first, because the helper requires 3.25.0 or higher.

```typescript
import { betaZodTool } from "@anthropic-ai/sdk/helpers/beta/zod";
import { z } from "zod";

const findSeats = betaZodTool({
  name: "find_seats",
  description: "Find open seats for a performance",
  inputSchema: z.object({
    show: z.string().describe("Title of the performance")
  }),
  run: async (input) => JSON.stringify({ show: input.show, open: 12 })
});
```

The alternative, `betaTool()`, avoids Zod but does not validate Claude's input at runtime.